# Code review: a shell script that calls the Claude Code CLI

The script under review:

```bash
claude --remote "Fix the login bug"
claude -p "Run the smoke test" --ref main
claude -p --prompt-suggestions --output-format json "query"
claude -p --replay-user-messages --output-format stream-json --verbose
claude --plugin-url https://example.com/a.zip https://example.com/b.zip
```

**Line 1.** `--remote` is deprecated. It is an alias for `--cloud`, existing-session form included, so please switch to `--cloud`.

**Line 2.** `--ref <branch>` works with `--environment`, where it sets the named ref that the new session's checkout is based on. Add the environment, and confirm the machine has Claude Code v2.1.224 or later.

**Line 3.** `--prompt-suggestions` emits a `prompt_suggestion` message, holding a predicted next user prompt, after turns that generate one. Besides `--print` (`-p`), it needs `--output-format stream-json` and `--verbose`; `json` doesn't meet the requirement. The consumer should also cope with receiving none, which can happen in very short conversations.

**Line 4.** `--replay-user-messages` sends most user messages from stdin back out on stdout as acknowledgment. It requires `stream-json` for input as well as output, and the input flag is missing.

**Line 5.** `--plugin-url` fetches a plugin `.zip` archive for this session only. Several URLs need either a repeated flag or one quoted, space-separated value.

Corrected lines 2 to 5:

```bash
claude -p "Run the smoke test" --environment ccpool_abc123 --ref main
claude -p --prompt-suggestions --output-format stream-json --verbose "query"
claude -p --input-format stream-json --output-format stream-json --verbose --replay-user-messages
claude --plugin-url "https://example.com/a.zip https://example.com/b.zip"
```